An idle chat, task, or Code session may still be present after its retention period in Claude Desktop on third-party (3P). One reason is that it was open on screen or running, which postpones removal to a later pass. Another applies to devices configured from a server: soon after contact with that server is lost, the app stops removing idle sessions. Both are rules of automatic deletion, the background process that deletes sessions whole.